**Troubleshooting: signing in to other apps with Claude on Team and Enterprise plans**

Signing in to other apps with Claude lets a user get into another app with their Claude account. The feature is in beta. The entries below cover situations that look like faults or gaps but match how the feature works.

**A user can't sign up for an app while connecting it to Claude.**
Check the plan first. On Enterprise plans, signing up for an app during the step of connecting it to Claude isn't available to users. For someone on an Enterprise plan, this is a limit of the feature and does not point to a problem with their account.

**A user on a Team plan doesn't know where to sign in.**
Send them to the other app. On Team plans, users can sign in with their Claude account on the app's own site.

**A user is still sent through the company's SSO when logging in to Claude.**
Single sign-on (SSO) is the arrangement in which people log in through their organization's identity system. If a Team or Enterprise organization requires SSO, its users continue to log in to Claude that way. Signing in to other apps with Claude offers no route around the requirement, so meeting the SSO login is expected.

When a report comes in, two questions sort most of these cases: which plan the user is on, Team or Enterprise, and whether the organization requires SSO for Claude.